A greenhouse-automation startup is adding a Claude agent to its Rust backend. The developer knows that Claude Managed Agents is in beta, so she starts writing a wrapper that sets a beta header on each request. She also cannot find the agent methods on the top level of the client.

Both problems have the same answer. In the Rust SDK (the `anthropic` crate), the Managed Agents methods sit under `client.beta()`, and those methods add their beta header themselves. The wrapper can be deleted. Agents are reached through `client.beta().agents()` and environments through `client.beta().environments()`. With `client` as the SDK client, a call needs no header code:

```rust
use anthropic::types::beta::agents::AgentCreateParams;

let params = AgentCreateParams::builder()
    .name("Greenhouse Helper")
    .model("claude-opus-5-6")
    .build();
let agent_id = client.beta().agents().create(params).await?.id;
```

Among the crate's cloud platform clients, only `platforms::aws` and `platforms::google_cloud` have these methods.